A beekeeping advice bot holds long chats, and its developer wants each exchange cached without marking individual messages by hand. On a message thread (beta on Claude Platform, where later turns send only new messages), a top-level `cache_control` does this. The API places it on the last cacheable block of each request's `messages`, so every turn reads the earlier conversation from the cache and writes the new turn.

The field is fixed: every request needs the same value as the create request, and a different value returns a 400 error with the code `thread_fingerprint_mismatch`. In the Python SDK:

```python
client = anthropic.Anthropic()

first = client.beta.messages.create(
    model="claude-opus-5-6",
    max_tokens=1024,
    cache_control={"type": "ephemeral"},
    system="You advise hobby beekeepers.",
    messages=[{"role": "user", "content": "My colony looks weak."}],
    thread={"type": "create"},
    betas=["message-threads-2026-08-12"],
)

second = client.beta.messages.create(
    model="claude-opus-5-6",
    max_tokens=1024,
    cache_control={"type": "ephemeral"},
    messages=[{"role": "user", "content": "Should I feed them now?"}],
    thread={"type": "continue", "previous_message_id": first.id},
    betas=["message-threads-2026-08-12"],
)
```

Caching starts once the conversation, `system` and `tools` reach the minimum cacheable length.